**Zoom MCP Server error-codes reference: two layers of failure**

The error-codes reference for the Zoom MCP Server belongs to the `zoom-mcp` skill of the partner-built Zoom plugin in the GitHub repository anthropics/knowledge-work-plugins. It opens by naming two places where errors can surface. One is the MCP (Model Context Protocol) protocol layer, which reports codes such as `-32001`, `-32602` and `-32603`. The other is the underlying Zoom API-style behavior behind a tool call, which can fail separately from the protocol.